Switching a Claude API project to another model, or changing its effort, alters what the model can do, so approval requires an eval. A developer saying that the responses looked good on inspection is not enough for that kind of change, which is called a tradeoff. The same inspection is sufficient for quality-neutral changes, the free wins, such as input-token hygiene or prompt caching. This is how the `/claude-api cost-optimize` workflow treats a user's own manual review when it is the sole check available.